A migration tool has dozens of Claude workers checking a web app's modules, and someone closes the terminal near the end. Starting again from nothing would repeat all the finished work and its token cost.

Claude's Python orchestration-mode example makes its fan-out to subagents idempotent, meaning safe to rerun, with a content-addressed journal. The journal is a local JSON file whose keys are SHA-256 hashes of subagent prompts. Before dispatching a subagent, the code hashes the prompt and returns any result recorded under that key:

```python
key = hashlib.sha256(prompt.encode()).hexdigest()
cached = _load_journal().get(key)
if cached is not None:
    return cached
result = compute()
```

`_load_journal()` reads the file into a dict, and `compute` runs the subagent, whose result is then saved. After an interruption, a rerun recomputes only the subtasks that never completed. The journal is application code, and a match requires the exact same prompt.